A **Draining** bucket in Enterprise Frontier Safeguards (EFS, beta) customer-owned storage on Amazon S3 is one that a workspace used before and none uses now. Five things must stay in place during that state: the bucket, its versioning, its lifecycle rules, its KMS key and its IAM roles. Waiting won't clear the status. Deleting the storage destination ends it, and so does selecting the bucket for a workspace again. When deletion isn't possible, speak with your Anthropic account team before you take away Anthropic's access.